A user who has a CSV file, an Excel file or the output of a SQL query, but no connected data warehouse, can still have that material analyzed in Claude. SQL results are pasted in, while CSV and Excel files are uploaded. This is how the Data plugin for Claude works without a connection, according to its marketplace listing.